A finance director at a logistics company is asked to approve spending on an AI coding tool for the engineering department. Before signing, she wants evidence of what other large organizations gained from it, and she wants to know who paid for that evidence.

In an article dated December 3, 2026, "Understanding the business value of Claude Code," Anthropic shared findings from an IDC study on this subject. The study looked at how four enterprises use Claude Code across the software development life cycle, the full set of stages through which software is built, and at the value those enterprises have realized. Two details belong in her notes. The IDC study was sponsored by Anthropic, and it covers four enterprises. She can read the article for the findings and state both the sponsorship and the number of companies when she presents them to her budget committee.